A developer who wants to resume a paused turn on the Claude API is using a capability that is still in beta. Two sets of terms cover it: the Beta Services section of the Service Specific Terms, and the developer's own agreement with Anthropic, such as the Commercial Terms of Service. The capability is named Resumable Messages, and `resumption-2026-10-08` is the beta header that belongs to it.